Inheriting from `BetaAbstractBrowserToolset20260801` turns a class of your own into a driver for Claude's browser use tool, meaning the component that actually operates the browser. The base class is in beta in Anthropic's Python and TypeScript SDKs. A subclass implements member methods such as `navigate`, `screenshot`, and `left_click`, adds the browser state report that every driver needs, and hands the real work to a backend you write around a library such as Playwright.

```python
class MyBrowser(BetaAbstractBrowserToolset20260801):
    def __init__(self, backend, **options):
        super().__init__(**options)
        self.backend = backend
```